**Q: "Taste alignment" — is that an Anthropic term?**

No. Yusuke Kaji, General Manager of AI for Business at Rakuten, coined it. He used "taste alignment" for a model's judgment on ambiguous calls lining up with his team's, which Rakuten observed in Claude Fable 5 even with minimal guidance. In Anthropic's July 2026 article on Rakuten, Kaji said: "Taste alignment is smoother with Fable than any previous model from your company, or any other model we've used." His comparison therefore covered both earlier Anthropic models and the other models Rakuten had used.